Serving a Claude model to users of Claude Desktop on 3P (third-party) with Microsoft Foundry takes a step in the portal and a step in the app's configuration. First, the administrator deploys each model to be served in the Microsoft Foundry portal for the resource and notes its **deployment name**. Those recorded deployment names are then listed in the `inferenceModels` configuration key.